**Found `high_risk` in our logs this morning. Did the command execute and get flagged afterwards?**

It never executed. In a Claude Managed Agents `auto` evaluation, where the server assesses each tool call, `reason_code: "high_risk"` with nested type `"deny"` records that the server evaluated the call as high-risk and denied it. A `bash` call that tries to delete a reports directory can be reported with these fields on its `agent.tool_use` event:

```json
{
  "name": "bash",
  "input": { "command": "rm -rf /workspace/reports" },
  "evaluated_permission": "deny",
  "evaluation": {
    "type": "auto",
    "evaluated_permission": { "type": "deny", "reason_code": "high_risk" }
  }
}
```

The agent receives an error tool result, the session keeps running, and your client cannot override the denial.